To collect older activity records in production, a client saves the data first and the cursor last. The opening request either resumes from a saved cursor or leaves `after_id` out, and each later request passes the preceding `last_id`:

```text
GET /v1/compliance/activities?limit=100
GET /v1/compliance/activities?after_id={last_id}&limit=100
```

Requests repeat until a response shows `has_more` as `false`. Once all covered pages are in storage, the last `last_id` is written as the new saved cursor. This pattern is the backfill loop for Anthropic's Compliance API Activity Feed.